The organization's effort cap for a model sets the upper limit on the default effort level in a Claude Enterprise organization. The default effort, which is the level new conversations on the default model start at, can't be set higher than the cap for that default model. If an admin later lowers the cap below the current default effort, the default effort is lowered to match it.